**Python beginner here. Does `eager_input_streaming` belong inside `input_schema` with my properties?**

No, it is a top-level key of the tool, next to `name`, `description` and `input_schema`. It enables fine-grained tool streaming in the Claude API, meaning the tool's input arrives unbuffered and unvalidated, possibly as partial or invalid JSON. In the Anthropic Python SDK, pass the tool in the `tools` list of `client.messages.stream(...)`:

```python
tool = {
    "name": "make_file",
    "description": "Write text to a file",
    "eager_input_streaming": True,
    "input_schema": {...},
}

with client.messages.stream(
    max_tokens=65536,
    model="claude-opus-5-6",
    tools=[tool],
    messages=messages,
) as stream:
    ...
```

Replace `{...}` with your schema, and supply your own `messages` list and `client = anthropic.Anthropic()`.